**Three.js 3D Viewer: a short briefing**

*What it is.* Three.js 3D Viewer is a plugin in the Claude marketplace, found at claude.com/marketplace/plugins/threejs-3d-viewer. Its listing sums it up in one line: "Demo 3D viewer that renders interactive 3D scenes and models using Three.js". The word "demo" is part of that description, and it appears again in the longer text, which calls the plugin a "Demo interactive 3D viewer powered by Three.js".

*What it is built on.* The plugin takes its name from the library behind it. Three.js is a JavaScript library, described in the listing as popular, whose purpose is rendering 3D graphics in the browser. The plugin uses it to render its interactive scenes and models.

*What it produces.* According to its marketplace page, the plugin does two things with 3D content: it generates it and it displays it. Three kinds of content are named, which are 3D scenes, models and animations.

*Where the results appear.* The output is shown directly in the conversation. A scene, model or animation that the plugin generates is displayed in the same exchange with Claude.

*How it is offered.* The marketplace page for Three.js 3D Viewer carries an "Add to Claude" link, which opens in a new tab.